Getting a parsed Pydantic object out of a streamed Claude API response takes three steps in the `anthropic` Python SDK 1.x. First, open the streaming helper with the class (here `Order`) as `output_format` and collect the final message. Second, fail if generation stopped for any reason besides `"end_turn"`. Third, take the result from the message attribute that holds it, `message.parsed_output`.

```python
with client.messages.stream(..., output_format=Order) as stream:
    message = stream.get_final_message()

if message.stop_reason != "end_turn":
    raise RuntimeError(f"No structured output: {message.stop_reason}")

order = message.parsed_output
```